**The video-sdk/windows skill**

`video-sdk/windows` is a skill in the partner-built Zoom plugin, a Claude plugin for planning, building and debugging Zoom integrations that lives in Anthropic's `knowledge-work-plugins` GitHub repository. The skill gives guidance for developing with the Zoom Video SDK for Windows in C++. Its front matter marks it `user-invocable: false` and declares five trigger phrases:

```yaml
name: video-sdk/windows
user-invocable: false
triggers:
  - "video sdk windows"
  - "windows video sdk"
  - "video sdk raw data windows"
  - "windows custom video"
  - "c++ video sdk"
```